Developers at a Dublin software consultancy report that Claude Code answers `model <id> is not available on bedrock`. Their administrator runs Claude apps gateway against Amazon Bedrock in an EU region and finds `runs only through an inference profile here` in the gateway log. On a gateway older than v2.1.295, the log would instead show AWS's own refusal, which contains `with on-demand throughput`.

Both log messages point to one cause. The gateway sent Bedrock a bare foundation-model ID, and the region doesn't serve that ID on demand.

The repair is in the gateway's configuration. Under `models:`, the administrator maps the model to the cross-region inference profile ID that matches the upstream's geography. For this EU region, that is an ID with the `eu.` prefix.